Reviewing pull requests each morning, analyzing CI failures overnight, auditing dependencies once a week, or bringing docs up to date after PRs merge are all recurring jobs that need not be started by hand. Scheduling in Claude Code covers them, and you pick among three mechanisms: the `/loop` command for repetition inside a CLI session, Desktop scheduled tasks on your own computer, or cloud scheduled tasks that execute in the cloud.